Developers who want a commerce agent wired to their own systems, or a review of one they have already built, can get either from within Claude Code. With the anthropics/commerce-agents repository cloned so that it is available to be read as the reference, they add the marketplace and then install the plugin:

```bash
claude plugin marketplace add anthropics/commerce-agents
claude plugin install commerce-builder@claude-commerce-agents
```

The plugin installed this way is commerce-builder, and the agents it scaffolds are built on the repository's packages.